Ever since a reminder to seek guidance was added, a print shop's order agent on `claude-haiku-5-5` consults a larger model about reprinting business cards. The shop's software already labels every order as routine or custom.

Extra consults are the known price of this pattern. With the advisor tool (beta on the Messages API, header `advisor-tool-2026-03-01`), an executor model can call a stronger advisor model, billed at the advisor's rates. The mid-conversation nudge, a reminder sent as a user message, raises the call rate, and that can drag trivially simple tasks into a needless consult.

One remedy is to delay it by raising `NUDGE_TURN` to 3, letting two-turn tasks end first. Another is to gate it on a task-complexity signal that the application already computes, here the order label. In Python, with `is_custom_order` coming from the shop's own data and `NUDGE_TEXT` holding the reminder:

```python
if turn == NUDGE_TURN - 1 and not advisor_called and is_custom_order:
    messages.append({"role": "user", "content": NUDGE_TEXT})
```